Imagine a Claude app that flags support tickets as urgent or not urgent. Its eval dataset should include tickets labeled as ones to flag (positives) and tickets labeled as ones to leave alone (negatives). Once both groups exist, missed flags and needless flags are different errors, and the grading should keep them apart. What to avoid is folding all results into a single pass-rate.